Five things about each agent stay in ABC Legal's hands: its prompt, its tool list, its trigger logic, its audit trail and the feedback loop on its outcomes. The legal document delivery company does not own the machinery that runs the agent. The models, console, memory, sessions and execution loop belong to Anthropic's managed infrastructure. Anthropic's August 2026 story on ABC Legal presents this as the division of responsibility in Claude Managed Agents.